IT departments often want to know what a new tool puts on users' machines. In this case, Anthropic's answer is a signed application for Windows and macOS that stays in ordinary user space, with nothing required at the kernel level. Mobile device management (MDM) and standard endpoint management tools can handle its deployment and management, and new versions come over standard auto-update channels. The application described is Claude Cowork, as explained in the Claude for legal adoption roadmap.